Entering a bill, creating a vendor and recording an expense in QuickBooks are three things that skills in Anthropic's Small Business plugin must never offer to do. Reading such records and staging the work somewhere else is all they can manage, because no tool exists for those writes. Writing is limited to invoices, estimates, customers, products, payment links, recurring invoices and payroll. The plugin's QuickBooks report traps file describes this as the sales-side-only write surface of the QuickBooks connector.